**Sandboxes test their own network before they run**

A connection that succeeds when it ought to fail is enough to stop a sandbox pod from starting in self-hosted Claude Managed Agents on Kubernetes. Cloud metadata services and the cluster's API Service are tried in `closed`, `gateway` and `publicInternet` modes alike. These tests are called startup checks. Passing them doesn't establish that cluster DNS is out of reach, since access opened by a network policy can go unnoticed. For that, use the separate DNS checks described in the release archive's documentation, at install time and after each policy change.